Two kinds of silence have separate timers on a self-hosted Claude Managed Agents server, and their names differ by one word. If a client's event stream keeps closing during quiet periods, the key to raise is the one that contains `event`: `limits.event_stream_idle_timeout` (`CMA_LIMITS__EVENT_STREAM_IDLE_TIMEOUT`). It defaults to `10m` and takes only values above zero. The key without that word, `limits.stream_idle_timeout`, applies when a model call's response goes silent.